What the work must reach decides the network access for a new Claude Tag environment, the sandboxed compute configuration that a Slack channel's sessions run in. If a known group of hosts is enough, an admin lists them in the environment's network access setting. If the work could lead to any domain, the level to pick is **Full**, and the environment list then shows it under the label **Full access**.